**Q: I thought Bedrock only spoke Converse and InvokeModel. Then I saw `bedrock-mantle` in a config file. What is it?**

`bedrock-mantle` is the Amazon Bedrock offering that serves the Messages API. Converse and InvokeModel belong to the other offering, `bedrock-runtime`. A `bedrock-mantle` request goes here:

```
bedrock-mantle.{region}.api.aws/anthropic/v1/messages
```

The SDK client for it is `AnthropicBedrockMantle`, and you authenticate with AWS IAM (SigV4) or an Amazon Bedrock API key. It accepts the `anthropic-beta` header, which enables the beta features that Amazon Bedrock supports. AWS operates this stack, and feature availability follows the Amazon Bedrock release schedule.